**Q: How do I create a new user in my organization from Go? I expected a `Users.New` call like on other resources.**

That method doesn't exist. In the Anthropic Go SDK (`anthropic-sdk-go`), an organization's users are managed through the beta service `client.Beta.Organization.Users`, which has five methods: `Get`, `Update`, `List`, `Remove` and `SignOut`. All five call endpoints under `/v1/organizations/users`, and none of them creates a user. With this service you can fetch one user, change one, list them, remove one or sign one out. The `New` method you may be thinking of belongs to a neighboring beta service: `client.Beta.Organization.Invites.New` creates an invite through POST /v1/organizations/invites.